**Auto-connect: authorizing a Claude connector once for everyone**

*Q: Admin here. Having every single employee authenticate a connector by hand is slowing our rollout. Is there an org-wide way to do it in Claude?*

Yes, the feature is called auto-connect. You authorize a connector one time for the entire organization, and team members inherit access automatically on first login. It is available for Team and Enterprise plans on Claude.

Compare that with the standard route. Ordinarily an Owner or Primary Owner enables a connector for the organization, which only makes it available, and each person then authenticates individually before using it. The Claude Help Center article on authorizing MCP connectors for your entire organization covers the setup.